Cox Communications reported a 7x return on its first year of AI investment in Anthropic's June 29, 2026 case study about its work with Claude and Accenture. The team of company president Mark Greatrex tracked that number deliberately, building business cases and reading back the ROI. That result, together with the operational gains beneath it, kept Cox investing even as other discretionary work was trimmed.